**SDK or manual WebSocket: two ways to connect to Zoom RTMS**

A backend can reach Zoom Realtime Media Streams (RTMS), Zoom's pipeline for live meeting, webinar and Video SDK media, by either of two routes. The zoom-rtms skill in the partner-built Zoom plugin of anthropics/knowledge-work-plugins recommends the SDK and compares the options this way.

| | SDK (`@zoom/rtms`) | Manual WebSocket |
|---|---|---|
| Best for | Most use cases | Custom protocols, other languages |
| Complexity | Low | High |
| Reason | It handles the WebSocket work | You implement the full two-phase protocol |

The contrast is clearest in how each route treats identifiers. Meetings and webinars are identified by `meeting_uuid`, and Video SDK sessions by `session_id`.

In the skill's JavaScript quick start, the SDK accepts either one transparently. The code imports `rtms` from `@zoom/rtms` and listens with `rtms.onWebhookEvent(({ event, payload }) => ...)`, acting only on `meeting.rtms_started`, `webinar.rtms_started` and `session.rtms_started`. It then creates `new rtms.Client()`, attaches handlers such as `onAudioData`, `onTranscriptData` and `onJoinConfirm`, and calls `client.join(payload)`. All WebSocket connections are handled automatically from there.

On the manual route, the backend picks the right identifier itself, because that value is part of the message it signs. The signature is a hex-encoded HMAC-SHA256 that uses the client secret as its key:

```javascript
const crypto = require('crypto');

function generateSignature(clientId, idValue, streamId, clientSecret) {
  const message = `${clientId},${idValue},${streamId}`;
  return crypto.createHmac('sha256', clientSecret).update(message).digest('hex');
}
```

Here `idValue` is the `meeting_uuid` for a meeting or webinar and the `session_id` for a Video SDK session.